First attempt, a crash; second attempt, an upload holding just thirteen characters. A developer adding Claude to a bus depot's timetable checker hit both problems in one afternoon. The `file:` argument of `$client->files->upload()` in the Anthropic PHP SDK accepts a `FileParam` or a string, and each attempt missed in a different way:

```php
$client->files->upload(file: fopen('timetable.txt', 'r')); // TypeError
$client->files->upload(file: 'timetable.txt');             // uploads the text "timetable.txt"
```

A raw handle is neither accepted type, so PHP raises a `TypeError`. A bare string is accepted, but the Files API upload treats it as the contents and never opens it as a path. Wrapping the handle solves both:

```php
use Anthropic\Core\FileParam;

$file = $client->files->upload(
    file: FileParam::fromResource(fopen('timetable.txt', 'r'), contentType: 'text/plain'),
);
```

Calling `$client->files` without a beta header requires SDK 0.43.0 or later.